An auction house asks an agent to draft lot descriptions for an estate sale and has defined an outcome for the session. Its backend closes the job when the first batch ends, then notices a second batch in the logs and wonders why no evaluation took place during the first.

Both effects are expected in Claude Managed Agents (beta). The batches are workflow runs, executions of programs that the agent writes to run many agents. When the agent reads a run's result, it can start another run, so the backend must check again for a new `workflow_run.created` before closing anything.

Evaluation of a defined outcome never starts while a run is open, whether the run is running or idle. The turn in which the agent reads the result can start one. The backend should keep its stream open past `workflow_run.status_ended`.